# How to Give the Claude Code Base Action an MCP Server

`anthropics/claude-code-base-action` runs Claude Code in GitHub Actions workflows. These steps connect an MCP server to the run and allow one of the server's tools.

**1. Describe the server.** An MCP config file has a top-level `mcpServers` object, and each key inside it is a server name. A server entry gives a `command`, an `args` array and an `env` object:

```json
{
  "mcpServers": {
    "server-name": {
      "command": "node",
      "args": ["./server.js"],
      "env": {
        "API_KEY": "your-api-key"
      }
    }
  }
}
```

**2. Pass the configuration.** It goes through the `--mcp-config` flag inside `claude_args`, the input whose contents are passed directly to the Claude CLI as arguments. The flag accepts a file path, such as `--mcp-config "path/to/mcp-config.json"`. It also accepts the JSON itself as an inline string, written as `--mcp-config '{"mcpServers":{...}}'` with the server entries filled in.

**3. Allow the server's tool.** `--mcp-config` can share `claude_args` with `--allowedTools`. In the action's README, the server's tool is listed as `mcp__server-name__custom_tool`, where double underscores separate the prefix, the server name and the tool name:

```yaml
- name: Run Claude Code with MCP and custom tools
  uses: anthropics/claude-code-base-action@beta
  with:
    prompt: "Access the custom MCP server and use its tools"
    claude_args: |
      --mcp-config "mcp-config.json"
      --allowedTools "Bash(git:*),Read,mcp__server-name__custom_tool"
    anthropic_api_key: ${{ secrets.ANTHROPIC_API_KEY }}
```

**4. Account for one fixed setting.** The action always sets the Claude Code setting `enableAllProjectMcpServers` to `true`, and the README's stated reason is to ensure that MCP servers work correctly. The action also enforces no trust boundaries of its own, and Claude reads project-level configuration such as `.mcp.json` from the working directory. The caller is responsible for making sure that the directory and the prompt are trusted.